`process_tool_call(tool_name, tool_input)` is the dispatcher in the Claude Cookbook Wolfram Alpha recipe (Python, April 3, 2024). Claude only requests the tool; this application function executes it. If the requested name is `"wolfram_alpha"`, it takes the `search_query` value from the input Claude supplied and returns the output of `wolfram_alpha_query`, the helper that calls the Wolfram Alpha LLM API.

```python
def process_tool_call(tool_name, tool_input):
    if tool_name == "wolfram_alpha":
        return wolfram_alpha_query(tool_input["search_query"])
```